A colleague shared an image-quantification pipeline with Pavel as a skill, a saved set of analysis steps for Claude Science. Pavel used to ask around for the latest version of such scripts, and he wants this one to run on his own workstation.

After he turns the shared skill on, he can ask Claude to run it, and he gets the author's updates, so he no longer has to chase the newest skill version.

Running it on his own compute has an extra requirement: he needs a copy of the skill's scripts on that machine. Turning the skill on isn't enough for the workstation run. Skill sharing itself needs a Team or Enterprise plan.